A chat product lets users edit their latest message, regenerate an answer, rewind, branch or restore a checkpoint, and its backend retries requests, uses `cache_control` markers, reorders `tools` and relies on server-side threshold compaction and context editing. On Claude Fable 5.2 or another Claude model with preserved thinking, none of that alters the prefix the API compares when a `thinking` block is replayed. Changing models is not a prefix edit either; a separate model check decides whether the new model can read the block. All such actions are classed as Tier 0 and require no change.